Token usage that would cost $100 at standard rates costs $110 when a Claude 4.6 or later model handles it only on US-based infrastructure. The mix of tokens doesn't matter, because cache reads and cache writes take the same 1.1x as input and output. With Claude Haiku 5.5 and a prompt above 100,000 tokens, the 1.1x is applied to the higher long-context prices. The setting behind this data residency pricing on the Claude API is `inference_geo: "us"`.